# Case Study: Triaging Five Access Requests for a Claude Tag Bundle

An administrator at a Claude Enterprise organization has five requests to give Claude network access. She will add domain entries (allow or block rules) to a Bundle through the Claude Tag API, which is in beta and open only to Enterprise organizations. Her calls carry an Enterprise Admin API key and the Claude Tag API headers, with the beta header value `experimental-claude-tag-2026-10-21`. The environment is one that Anthropic hosts.

1. **"SSH to the build server."** She declines. In an Anthropic-hosted environment, allow entries can't grant a non-HTTP protocol. Private network addresses and HTTPS on ports other than 443 are out of reach too.
2. **"Allow `wiki`."** The API refuses dotless names, `localhost` included, so she asks for the full host name.
3. **"Allow `*.com`."** A wildcard over a top-level domain is refused as well. The form `*` does match every host, but only in an allow entry with no other host.
4. **"Allow `https://example.com/help` and the subdomains."** Hosts take no scheme, port or path. She lists `example.com` for the host itself and `*.example.com` for everything beneath it at any depth, because the wildcard alone omits the bare name.
5. **"Only `GET` and `PUT` on the file service."** She adds an allow entry that names the host and lists both methods:

```json
{
  "match": {"hosts": ["files.example.com"], "methods": ["GET", "PUT"]},
  "action": {"type": "allow"}
}
```

She then reviews credentials and other allow entries, since other methods still go through when either matches them. The `*.example.com` entry from request 4 is such a case: it also matches `files.example.com`.